Marta is merging two onboarding cheat sheets for her mobile team, and they disagree. One engineer's notes say to type `/cost` in Claude Code, while another's say `/usage`. She has been planning to list both with separate explanations and is trying to work out how they differ.

She needs only one entry. In Claude Code, `/cost` is an alias for `/usage`, meaning a second name for the same command. Either of these lines does the job:

```
/cost
/usage
```

Her sheet should also mention that Claude Code recognizes a command only at the start of a message, so the name cannot sit in the middle of a sentence. `/usage` is among the commands that Claude Code runs immediately while Claude is responding, without interrupting the response.